**What type of profile do I get if I say nothing about access type? We're an API reseller setting up Linked billing.**

You get an `application` profile, which isn't what a reseller should create. Anthropic's samples for Linked billing (beta on the Claude API) omit `access_type`, and omitting it creates the `application` type. The user profile in question is the one that the customer's Claude organization gets connected to when the customer approves your OAuth app. Because your organization resells API access, add this field to the request that creates the customer's profile:

```json
"access_type": "passthrough"
```

Send it alongside the other fields at creation. Copying the samples unchanged leaves it out.